After a spring sale, a marketing coordinator at a stationery company needs several narrow answers about purchases in Commerce Layer. She wants to see which ones were tied to the discount campaign, how they were spread across days and currencies, and which recent ones came from addresses at a few partner firms.

The Commerce Layer Metrics MCP server, which she can add to Claude from its marketplace listing, includes specific order query tools besides its general ones such as `orders-search`:

```
latest-archived-orders
latest-placed-orders-from-customers-with-specific-email-domains
orders-associated-with-a-specific-promotion
orders-by-bundle
orders-by-currency
orders-by-day
```

By name, `orders-associated-with-a-specific-promotion` fits the campaign question, while `orders-by-day` and `orders-by-currency` fit the spread. `latest-placed-orders-from-customers-with-specific-email-domains` corresponds to the partner firms. The remaining two, `orders-by-bundle` and `latest-archived-orders`, are named for bundles and archived orders. The server exposes these tools to interact with the Commerce Layer Metrics API.